At its June 30, 2026 launch, Claude Sonnet 5 had two headline size limits: a context window of 1M tokens and a maximum output of 128k tokens. Its tools and platform features matched the set offered on Claude Sonnet 4.6, with a single exception. Priority Tier was not available on Claude Sonnet 5, so that one feature did not carry over from the older model.